**Decision guide: matching a Zoom Apps SDK complaint to its answer**

"Forum-Derived Top Questions (Zoom Apps)" is a troubleshooting file in the Zoom Apps SDK skill of the Zoom plugin for Claude, found among the partner-built plugins of the anthropics/knowledge-work-plugins repository. It collects the most common forum questions about the Zoom Apps SDK as a checklist. Three kinds of complaint each have their own branch.

**If the app won't load or the panel is blank,** check the three causes that the checklist calls most common:

1. The Marketplace allowlist does not include the app's domain.
2. The app is being opened in a normal browser, where it needs preview/demo mode.
3. Mixed content is being blocked, or the dev tunnel lacks HTTPS.

**If the error is a "zoomSdk redeclaration",** look at how the SDK is loaded. This failure belongs to CDN loading, because the CDN has already defined `window.zoomSdk` and the app's own code then declares `let zoomSdk = ...` on top of it. Two ways out exist. Keep the CDN and write:

```js
const sdk = window.zoomSdk
```

Alternatively, load the SDK with an NPM import.

**If the question is about authentication,** such as "How does In-Client OAuth work?" or "Do I use OAuth redirects?", the checklist recommends describing In-Client OAuth (PKCE) and the required scopes, and making clear how it differs from the OAuth flows used with the REST API.

The branches differ in what they call for. A blank panel leads to checks of configuration and environment, a redeclaration leads to a change in the app's code, and an auth question leads to an explanation.